An accessibility-audit product has two targets for each website scan: fix the image descriptions and fix the heading order. The developer describes each target as its own goal at startup, omits grading criteria from one of them, and receives a 400.

In Claude Managed Agents, a session's goal is given by a `user.define_outcome` event. An outcome-driven session takes a single call: pass that event in `initial_events` on session creation instead of creating the session and then sending it. Two rules apply, and this request broke both. More than one `user.define_outcome` in the list returns 400, and a `user.define_outcome` without a `rubric` returns 400.

The corrected request carries exactly one `user.define_outcome` whose `rubric` covers both targets. `user.message` events may accompany it, up to 50 events in total. Since the list is non-empty, the session is created directly in `running`.